**Lazy authentication for Claude connectors**

Lazy authentication is a pattern for remote MCP servers used as connectors in Claude. It lets people start right away with the tools that don't need their account. Sign-in is deferred: the person is asked to sign in only when Claude reaches a tool that does need their account. It suits a server that offers some of its tools without requiring the user's account.